**Durability of webhook subscription state in MCP Events**

Durable subscription state is not required by the MCP Events extension (SEP-3415, created 2026-10-05) when the TTLs that a server grants are short. If the server loses its webhook subscription records, clients create them again on their next refresh. The cursor that the client has persisted covers the gap, provided the event type is backed by a durable upstream. The exception is a server that grants no-expiry subscriptions, which would need this state to be durable.